In the Clinical Trial Forecast skill (anthropics/life-sciences repository), the `sim_finalize` prompt places Claude in a sandboxed working directory that holds an accepted Monte Carlo simulation: `simulate.py`, `params.json`, `results.json`, `sim_report.md`, `run_log.txt`, `brief.md` and `figures/`. The tools provided are Bash (python3 with numpy, scipy, pandas and matplotlib), Read, Write, Edit, Glob and Grep. Claude has no network and no access outside that directory.